**Q: I remember the Zoom plugin's `device-change` example having a handler with no arguments. Is that so? And what do I listen to for chat and recording?**

You remember correctly. The Component View skill of the partner-built Zoom plugin in anthropics/knowledge-work-plugins handles `device-change` with a callback that takes no payload. It is one of two media device events in Zoom Meeting SDK Web Component View. The other is `media-sdk-change`, whose example callback does receive a payload.

Chat messages arrive through `chat-on-message`, and recording status arrives through `recording-change`.

```javascript
client.on('device-change', () => {
  console.log('Device changed');
});

client.on('chat-on-message', (payload) => {
  console.log('Chat message:', payload);
});

client.on('recording-change', (payload) => {
  console.log('Recording status:', payload);
});
```